In the prompt for a dependency-upgrade bot, a developer wrote: "If a repository is big, the helper assigned to it should launch its own background job with more helpers." No second-level job ever appears.

The bot uses dynamic workflows (beta) in Claude Managed Agents. An agent writes a workflow, a program that runs many agents and combines their results, and the server executes it as a workflow run whose agents work in session threads. Only the agent on the session's primary thread can start runs. An agent working in a run's thread can't start a run of its own, so runs don't nest.

The developer rewrites the instruction for the primary agent. It can split the work into phases within one workflow, or start a separate run for a large repository, within the default of 10 runs open at once per session.